**A script in the sandbox calls a weather API with a key**

Suppose a Claude Managed Agents job runs a script that requests data from a weather service requiring an API key. The key does not have to be visible inside the agent's container. The script can work with a stand-in value, and the platform swaps in the true key at egress, as the traffic exits. Storing the key as an `environment_variable` credential produces this behavior, leaving only the placeholder in the sandbox.